**I've used `claude-haiku-4-5` as a "give me the newest snapshot" name for a while. So `claude-sonnet-4-6` works the same way and keeps me on the best version automatically, right?**

No, although the resemblance makes this a common misreading. `claude-haiku-4-5` is a Claude API alias that points to the most recent dated snapshot of Claude Haiku 4.5. `claude-sonnet-4-6` has the same look but is the snapshot itself.

For the Claude 4.6 generation and later, the dateless ID is the canonical model ID of the release, and it maps to a single, fixed snapshot. It doesn't act as an evergreen pointer that routes to whichever version is latest or performs best. Updated versions ship under new IDs, so moving to one means changing the ID in your requests.